A PHP developer maintaining a spreadsheet analysis plugin configures a Claude tool with named constants. After upgrading the Claude PHP SDK to v1, she dumps the tool object and sees plain values where her constants used to be. She considers rewriting every call that builds a tool.

The calls can stay. In v1, the version for Claude API version `2026-10-21`, `with()` and setters like `withAllowedCallers()` accept either an enum case (a named member such as `AllowedCaller::DIRECT`) or that case's value, just as before. What differs is storage: v1 holds the value, matching what the property types already declared, while earlier versions held the case as passed.

```php
$tool = CodeExecutionTool20250825::with(allowedCallers: [AllowedCaller::DIRECT]);
// $tool->allowedCallers now contains AllowedCaller::DIRECT->value
```

The code worth reviewing is whatever reads such a property back.